# Welcome memo: writing Python against Claude Models on Google Cloud (Anthropic managed)

You already know the Claude API's Python SDK, so most of your habits carry over. Our services reach Claude through Claude Models on Google Cloud (Anthropic managed), and the SDK client for it is in beta.

When you borrow a Claude API sample, edit two things: the import and the client constructor. The call itself stays as written.

```python
from anthropic import AnthropicGoogleCloud

client = AnthropicGoogleCloud()

message = client.messages.create(
    model="claude-opus-5-6",
    max_tokens=1024,
    messages=[{"role": "user", "content": "Hello, Claude"}],
)
print(message)
```

With an empty constructor, the workspace ID (it begins with `wrkspc_`) comes from `ANTHROPIC_GOOGLE_CLOUD_WORKSPACE_ID`. A `workspace_id` argument overrides the variable. Supply neither and the client raises an error, unless a base URL is set. Organization-level, user profile and `/v1/compliance/` routes are the exception and need no workspace ID. Colleagues in other languages spell the option `workspaceId` (TypeScript, PHP), `WorkspaceID` (Go), `.workspaceId()` (Java), `.workspace_id()` (Rust) or `GoogleCloudClientOptions.WorkspaceId` (C#).

Model strings need no translation, since the IDs match the Claude API's. Among those offered:

- Claude Fable: `claude-fable-5-2`, `claude-fable-5-1`, `claude-fable-5`
- Claude Opus: `claude-opus-5-6`, `claude-opus-5-5`, `claude-opus-5`, `claude-opus-4-8`, `claude-opus-4-7`, `claude-opus-4-6`
- Claude Sonnet: `claude-sonnet-5-6`, `claude-sonnet-5-5`, `claude-sonnet-5`, `claude-sonnet-4-6`
- Claude Haiku: `claude-haiku-5-5`

One caution applies to the model in the example. Any organization that has a zero data retention (ZDR) arrangement should confirm that it covers Claude Opus 5.6 before calling `claude-opus-5-6` on this offering.